A marketing agency has two organizations on the Claude API and stores client brainstorming chats in one database. A worker resumes each chat through whichever organization is free. The developer is moving this setup from Claude Opus 5.5 to Claude Opus 5.6.

That routing would lose reasoning. Thinking blocks, the parts of a conversation that hold the model's reasoning, are tied to an account on Claude Opus 5.6. They work only in the account that produced them or in a linked one, and the API drops them elsewhere. On the Claude API, an account means an organization.

The fix is to replay each stored conversation through its original account, so the agency records which organization started each chat. To move conversations between its own organizations, it can ask its account team about linking them. Migrations from Claude Opus 5, 4.8, 4.7, 4.6, 4.5, 4.1 and Claude Sonnet 5 face the same change.